A ferry operator's timetable assistant has a nightly report that should use the same wording as the Claude Console. Its developer counts six labels on screen but only four values in the data he fetches for the company's Amazon S3 bucket.

The bucket is customer-owned storage for Enterprise Frontier Safeguards (EFS), a beta feature. The Admin API's `status.type` has four lifecycle values: `pending_configuration`, `available`, `active`, and `draining`. The Console shows these as **Needs setup**, **Ready**, **Active**, and **Draining**. Its other two labels come from pairing the type with a second field in `status`:

- **Failed last check**: the type is `available` or `active`, and `healthy` is `false`.
- **Deleting**: the type is `draining`, and `removal_started` is `true`.

His report should test those two combinations first, then fall back to the one-to-one mapping. A `healthy` value of `true` can be out of date, so it doesn't prove that the bucket works.